**Editing a skill without quitting the session**

Noor, a technical writer, is tuning a set of instructions that teaches Claude Code her company's release-note style. Her routine is tedious: change a sentence, quit, relaunch, test, repeat. Each relaunch also interrupts the conversation in which she was testing.

Those instructions are a skill, and the restarts became unnecessary with automatic skill hot-reload. Claude Code 2.1.0 (January 7, 2026) added it: skills created or modified in either of two folders became available immediately, without restarting the session.

```text
~/.claude/skills
.claude/skills
```

Noor keeps her skill in one of these locations, saves her edit and tries the skill again in the session that is already open. Hot-reload covered brand-new skills as well as changed ones, so a second skill that she creates there for changelog titles is also available right away.